If the first invitation to a newly provided Claude Enterprise organization went unaccepted and has lapsed, the account manager is the person to contact. Anthropic sends this invitation to the Primary Owner when it provides the organization, and it gets no extra time: the 21-day expiration that governs other member invitations covers the initial Primary Owner invitation as well.